`"code_execution_20260521"` in a tool's `allowed_callers` array means the same to the Claude API as `"code_execution_20260120"`. Each value lets code running in the code execution sandbox call the tool, and the two are interchangeable. These lines are therefore equivalent:

```json
"allowed_callers": ["code_execution_20260120"]
```

```json
"allowed_callers": ["code_execution_20260521"]
```

A request that declares the `code_execution_20260120` tool satisfies a tool with either line, and so does a request that declares the `code_execution_20260521` tool.